**I've inherited an older Zoom Team Chat app that has a verification token configured. A colleague says that's the legacy route and the secret token is the preferred one. Correct?**

Your colleague is right. The Zoom plugin's Team Chat environment variable reference, in Anthropic's knowledge-work-plugins repository, marks `ZOOM_VERIFICATION_TOKEN` as "Legacy only". It serves the legacy verification path, and its value is found in Zoom Marketplace's legacy fields for older apps. The reference's note reads: "Prefer secret-token signature verification over legacy verification token." The secret token is the `ZOOM_SECRET_TOKEN` key, which is recommended for event and webhook signature verification and is found in Zoom Marketplace under Event Subscriptions -> Secret Token.